Developers at a logistics company tell their administrator that new coding sessions in Claude Desktop now start in a different permission mode. He never turned that on; his third-party (3P) configuration doesn't mention it at all.

The missing key is the cause. Claude Desktop v2.9939.2, released 2026-09-24, changed `autoModeEnabled`. Unless it is `false`, new Code tab sessions start in Auto mode where the selected model supports it, and an unset key now offers Auto mode in the Code tab, which previously needed `true`. Cowork and Chat were unchanged: only `true` offers it in Cowork, where sessions still start by asking before each action unless the user last picked "Automatically approve". To keep Auto mode off, he sets `autoModeEnabled` to `false`, or sets `disableAutoMode` to `"disable"` in Claude Code's `managed-settings.json`.